With an API key copied from the Claude Console, a developer can launch a containerized desktop that Claude controls through the Claude API. The key goes into the shell as `ANTHROPIC_API_KEY`, replacing the placeholder below, and Docker then forwards it along with a volume mount and four port mappings:

```bash
export ANTHROPIC_API_KEY=%your_api_key%
docker run -e ANTHROPIC_API_KEY=$ANTHROPIC_API_KEY -v $HOME/.anthropic:/home/computeruse/.anthropic -p 5900:5900 -p 8501:8501 -p 6080:6080 -p 8080:8080 -it ghcr.io/anthropics/anthropic-quickstarts:computer-use-demo-latest
```

These two steps are the Claude API quickstart for the Anthropic Computer Use Demo in anthropics/claude-quickstarts.